An agency builds travel-planning assistants and saves each conversation so that a traveler can pick it up later. It now wants to resume saved Claude Fable 5.2 conversations through a second, unrelated account.

The account matters because of thinking blocks, the `thinking` content that carries the model's reasoning in a Messages API conversation. The API drops Claude Fable 5.2 thinking blocks that another account produced. A trip plan replayed through the unrelated account would continue without those blocks.

To keep them, the agency replays each stored conversation through the account that produced it, or through an account linked to that one. Recording the originating account beside each saved conversation gives the agency's code what it needs to choose the right one.